A federation rule's `match` block decides whether Anthropic accepts a JWT in Workload Identity Federation. A token can pass verification and still be refused with `401 authentication_error` when its claims do not satisfy this block. To diagnose the mismatch, decode the JWT and go through each claim against the rule. Remember that `subject_prefix` is compared case-sensitively and that `audience` needs an element that matches exactly.